`srt` is the command of the sandbox runtime, `@anthropic-ai/sandbox-runtime`, a beta research preview that isolates a whole process. Install the package globally, under a prefix outside every path you allow writes to:

```bash
npm install -g @anthropic-ai/sandbox-runtime
```

With the settings file in place, start Claude Code from your project directory:

```bash
srt claude
```

Standalone MCP servers and other helper processes can be sandboxed with `srt` as well.